**I limited Claude Code to our Engineering group, yet people in other teams still have it. What did I miss?**

Check their organization role. In Claude Enterprise, group-based access comes from the custom roles you assign to each group, and it only takes effect for members whose organization role is set to Custom. Anyone left on the built-in User role keeps everything that is enabled org-wide, including Claude Code.

The setup you're after is a standard use of groups: gate high-intensity surfaces so that, for example, only "Engineering" members can use Claude Code while other users see Chat and Cowork only. To make it work, assign the appropriate custom role to each group and set the affected members' organization role to Custom.